**Telling the Claude API which RBAC Group to delete**

A delete request identifies its target by placing the group's ID, a string such as `rbac_group_012rppKaSVsmTo6NqRDXQXNF`, at the end of `/v1/organizations/rbac_groups/`. That value is the `rbac_group_id` path parameter, and Delete RBAC Group has no other path parameter. A version string such as `2026-10-21` may be sent as well, through the optional `anthropic-version` header. Claude Enterprise organizations are the only ones with access to this endpoint.